**Glossary of trust terms in the EFS CloudFormation template**

These terms describe how Anthropic is admitted to a customer-held Amazon S3 bucket under Enterprise Frontier Safeguards (EFS). They cover the ingest, read, maintenance, media-erasure and verify roles.

**Broker role.** A role named `anthropic-storage-broker-*` in AWS account `804820989669`. Brokers assume roles in the customer's account, such as `anthropic-efs-${RoleDigest}-ingest`, and that is Anthropic's route to the bucket.

**Organization check.** The `aws:PrincipalOrgID` condition, which requires each call to come from Anthropic's AWS organization.

**External ID.** The `sts:ExternalId` value on every assume-role call, identical across these five roles in one stack. Its form is `anthropic-efs:<OrganizationId>:<UserProfileId>`, or `anthropic-efs:<OrganizationId>` if UserProfileId is empty. The shorter form admits calls that Anthropic makes for the entire organization, and those can include calls for that company's other customers.

**Source identity.** The purpose label, checked as `sts:SourceIdentity`, that a role must accept before the call succeeds:

| Role suffix | Accepted values |
|---|---|
| `-ingest` | `anthropic-efs-ingest` |
| `-read` | `anthropic-efs-read` |
| `-verify` | `anthropic-efs-verify` |
| `-media-erasure` | `anthropic-efs-purge` |
| `-maintenance` | `anthropic-efs-maint-manifest`, `anthropic-efs-maint-rewrite`, `anthropic-efs-maint-reclaim`, `anthropic-efs-maint-backstop` |

**Trust statements.** The pair found on each role. `AnthropicRolesAssumeWithExternalIdAndPurpose` allows `sts:AssumeRole`, and `AnthropicRolesNameTheirPurpose` allows `sts:SetSourceIdentity`.

**Inline policy.** The one permissions policy that each role carries, named after the job: `anthropic-ingest`, `anthropic-read`, `anthropic-maintenance`, `anthropic-media-erasure` or `anthropic-verify`.